Before launch, a developer of a print shop's order-intake agent adds a task: write a layer that encrypts the agent's stored credentials in PostgreSQL. A self-hosted Claude Managed Agents server with `store.backend: postgres` already encrypts them.

It uses `store.credentials_encryption_key`, 32 random bytes in base64, which the Docker Compose and Kubernetes installs set. The key is environment only: it arrives as `CMA_STORE__CREDENTIALS_ENCRYPTION_KEY`, and the server doesn't start if it appears in the settings file.

Without a key, the server doesn't start unless `store.allow_unencrypted_credentials` (default `false`) is `true`, and then credentials are stored in plain text. Even that opt-out needs a key if the database has ever had one, with Docker Compose, with `git.allowed_hostnames` set, or when OAuth credentials are stored without a secret manager. Losing or overwriting the only copy loses the credentials that it encrypted.